**Q: NetSuite vs. Xero in cash-flow-snapshot: what comes from each?**

In the cash-flow-snapshot skill, part of Anthropic's small-business plugin, both are accounting ledgers that can feed the cash forecast, and whichever is connected supplies the ledger data.

NetSuite supplies accounts receivable (AR), accounts payable (AP), fixed costs and the cash balance, read via reports and SuiteQL.

Xero supplies aged receivables, bills, bank account balances and the organisation record, which holds the currency and the financial year.

Each therefore provides a cash figure: the cash balance in NetSuite's case and bank account balances in Xero's.